**The `App` class in `@modelcontextprotocol/ext-apps`**

`App` is the client-side class that an MCP App's user interface uses to communicate with its host. An MCP App is an interactive UI served by a Model Context Protocol server, and the host is the application that renders it. UI code written in TypeScript imports `App` from the `@modelcontextprotocol/ext-apps` package and constructs an instance from an object with two fields, `name` and `version`:

```typescript
import { App } from "@modelcontextprotocol/ext-apps";

const app = new App({ name: "Get Time App", version: "1.0.0" });
```